Arjun leads a frontend team and wants Claude Code to reply in a friendlier, bulleted format for junior developers. He likes how it writes code now and doesn't want the new format to change that.

He needs a custom output style, a Markdown file of instructions for Claude's role, tone, and response format, with one frontmatter field set. `keep-coding-instructions: true` keeps Claude Code's software engineering instructions alongside the style. It suits anyone who is changing how Claude communicates but still wants it coding the same way.

```markdown
---
name: Friendly bullets
keep-coding-instructions: true
---

Use a friendly tone and summarize changes as bullet points.
```

The field defaults to `false`. His colleague who uses Claude Code purely as a writing assistant should leave the line out, since Claude won't be doing software engineering under her style.